Over the years, an agency account manager has watched her client's style guide get copied into three different tools, and the copies no longer match. She worries that brand discovery will count one guide three times or rely on a stale copy.

The discover-brand skill in Tribe AI's Brand Voice plugin for Claude Cowork gives Claude three rules for avoiding duplicates. Claude tracks source URLs to detect the same document across platforms. When the same content appears on multiple platforms, it prefers the most recently updated version. It also notes when Notion federation, in which Notion AI Search returns results from connected sources, brings back material from other platforms, so that it avoids double-searching. Among the client's three copies, the latest updated one is preferred.